**The MCP auth group liked my problem pitch. Does that mean it's accepted? What do I do now?**

It isn't accepted yet. The Model Context Protocol (MCP) Authorization Interest Group gives feedback and signals support, while acceptance stays with Maintainers and Core Maintainers.

Once the group has judged your problem both worth solving and belonging in MCP, the next steps are yours as proposer. Draft a SEP, or a pull request to `modelcontextprotocol/ext-auth` (the repository for authorization extension specifications), through the normal SEP process. Get sponsorship in the way the SEP guidelines describe. Then come back to the biweekly Auth IG Call as the draft matures, presenting your progress and demos so that the group's feedback shapes it along the way.